**`group_by[]=rbac_group_id` on Get Chat Project Usage**

`group_by[]=rbac_group_id` splits project activity by RBAC group on the Claude API's beta Get Chat Project Usage endpoint, which needs a Claude Enterprise plan and a `read:analytics` API key. A user is attributed to every group they held at any point during each covered UTC day. The grouped rows are therefore not an exclusive partition, and their sum can exceed organization-level totals.

```
GET /v1/organizations/analytics/apps/chat/projects?date=2026-03-02&group_by[]=rbac_group_id
```